An `add` tool written in Go needs two integers before it can compute anything, and they arrive as JSON inside one of the content blocks of Claude's response. A manual loop declares a struct with tagged fields to receive them, finds the right block with a type switch, and decodes the input.

```go
for _, block := range resp.Content {
    switch variant := block.AsAny().(type) {
    case anthropic.ToolUseBlock:
        var in struct {
            A int `json:"a"`
            B int `json:"b"`
        }
        if err := json.Unmarshal([]byte(variant.JSON.Input.Raw()), &in); err != nil {
            log.Fatal(err)
        }
    }
}
```

The matching case in the Claude Go SDK is `anthropic.ToolUseBlock`.